**When more than one eligibility case seems to fit**

A company might resell Claude on its own platform and also have an Anthropic account team. Because the cases are ordered and the first match wins, that company follows the platform case. The order runs from platform operators to cloud provider users, then to organizations with an account team, and last to those without one. This sequence governs whether Claude Opus 5.6 may be used under legacy zero data retention (Legacy ZDR), for which not every arrangement holder qualifies. It does not govern App Attest apps or requests using Enterprise Frontier Safeguards (EFS).